The README of the law-student plugin in Anthropic's claude-for-legal repository advises: "Connect a research tool first — the citation guardrails depend on it." The plugin runs with or without one. When no research tool is connected, every citation carries the tag `[verify]`, and the reviewer note placed above each deliverable records that sources weren't verified. With a tool connected, the plugin does more of the verification on the student's behalf.